**Q: Quick check from someone still learning this provider. If a user types a link into their message and nobody configured `user_input`, that setting lets the agent fetch it?**

Yes. In the `anthropic_beta_agent` data source of the Anthropic Terraform provider (public beta), which reads a Managed Agents agent, `user_input` says whether URLs in the text of user messages may be fetched. It is null when not set, and null allows them.

You will find it at `tools.agent_toolset_20260401.configs.web_fetch.url_sources.user_input`. It is read-only, and its type is Attributes rather than Boolean, so expect a nested object. It is one of three attributes inside `url_sources`, which describes the sources that contribute URLs the `web_fetch` tool may fetch. The other two are `client_tool_results` and `server_tool_results`.